Step three of `/analyze`, a skill in Anthropic's Data Analyst plugin, is the analysis itself. Claude is told to calculate relevant metrics, aggregations and comparisons, and to identify patterns, trends, outliers and anomalies. It also compares across dimensions such as time periods, segments and categories. For complex analyses, the skill says to break the problem into sub-questions and address each one.